`POST /v1/organizations/ip_allowlist` replaces the IP allowlist of a Claude Console organization, and `POST /v1/organizations/compliance_settings` turns the Compliance API on or off. Both Admin API requests are sensitive actions in the security and monitoring group, since they affect how the organization is protected or monitored. Send them with an access token that has the `org:admin` scope; by default, API keys cannot perform sensitive actions.